**I usually build fairly lean models, maybe a dozen revenue lines. How much detail does Anthropic's initiating-coverage skill expect?**

It expects more than a dozen. Task 2 (Financial Modeling) of the initiating-coverage skill, found in the equity-research plugin of anthropics/financial-services on GitHub, sets three size targets. The Income Statement should contain 40-50 line items. The Revenue Model should have 20-30 rows for the breakdown by product and 15-20 rows for the breakdown by geography. These counts appear in both the completeness standard and the success criteria for the task.